The markdown-to-word component belongs to Pagespool's Markdown to Word plugin in the Claude marketplace. Its description says to use it when someone wants text as a Word document (.docx) that they can edit, or as an EPUB book for an e-reader such as a Kobo or Kindle. It covers Markdown that the person already has, with notes and a README given as examples.